Alter Domus, which administers private markets funds, had its growth held back by manual processing before it adopted Claude, according to Anthropic's case study. Every capital call, distribution and quarterly valuation arrived as a document that someone read, keyed and checked, and each new fund brought more of them. Finding answers was also slow. Policies, procedures and client guidance sat across different systems, funds and jurisdictions, so specialists spent longer finding the right answer than acting on it.